Whether a topic falls within a Model Context Protocol (MCP) group's charter, or whether the group has the right to decide a matter, is not settled inside the group. Those scope and authority disputes should go straight to Core Maintainers, as should conflicts spanning multiple groups, code of conduct or behavioral concerns, and disputes over membership or participation. In-scope technical and design arguments stay local at first, through lazy consensus and then a vote in Working Groups, or a Facilitator's search for rough consensus in Interest Groups. SEP-2149 (created 2025-01-15, Final) defines this escalation path.